A full screen dashboard built as an MCP App for Claude often has more detail than it shows at once. The recommended ways to disclose that detail are a sidebar that collapses, a set of tabs, or pagination. These patterns stand in for floating panels, which full screen mode's design constraints exclude for MCP Apps, the interactive interfaces that appear in Claude conversations.